"If I hand this over, do I still own it?" asks a retired science teacher who has written new material for a lesson preparation tool in Anthropic's k12-teacher-skills project on GitHub.

Under the project's Individual Contributor License Agreement (CLA), version 2.2, ownership remains with him. The agreement says that Contributors reserve "all right, title, and interest" in and to their Contributions, meaning the original work they intentionally submit to Anthropic for its products. There is one exception: the license that the CLA itself grants. That license goes to two groups, Anthropic and the recipients of software that Anthropic distributes. The teacher is thus giving those parties a license to his material on the CLA's terms, while everything outside that license stays reserved to him.